`GET /metrics` is the Prometheus endpoint of the Claude Code self-hosted orchestrator, the optional process that starts runners as cloud sessions queue. It shares a port with `/healthz`, set by `--health-port` and defaulting to 8080, and the runner exposes its own `/metrics` on its `--health-port` in the same way. Every orchestrator series begins with `claude_code_self_hosted_orchestrator_`. One series, shown below, always has the value `1` and carries identifying labels; `pool_id` is the environment ID. Self-hosted environments are in public beta on Team and Enterprise plans.

```
claude_code_self_hosted_orchestrator_info{version,pool_id,orchestrator_uuid,hostname}
```